Managed Agents outcomes (beta), which set a measurable goal for a Claude Managed Agents session, are classed as "Not eligible" for zero data retention, abbreviated ZDR. One exception is stated: self-hosted Managed Agents under Legacy ZDR. The ineligibility is listed alongside a note on how sessions store data. A session is a stateful resource, and its transcript stays in place until the developer deletes it, which holds for a session that worked toward an outcome as well.